A product manager at a legal software company faces a crowded roadmap, because customers in different fields of law and different countries each ask for something else. Legora, which builds AI-powered technology for law firms and in-house legal teams, works in the same market, and its CEO Max Junestrand described how Claude helps. "Claude gives us the flexibility to build more diverse solutions faster," he said in Anthropic's customer story about the company. The story explains why this matters in legal tech: every practice area and jurisdiction has different requirements. It presents the point as a benefit that reaches beyond individual productivity gains. One form it takes on Legora's platform is agentic workflows that adapt to different practice areas and case types.